The migration from Claude Opus 4.8 to Claude Opus 5.6 alters two things about thinking. First, the effort parameter, which steers how much the model thinks, defaults to `medium` on the Claude API with Claude Opus 5.6, where Claude Opus 4.8 defaults to `high`. Second, the thinking mode is "Adaptive (always on)" on Claude Opus 5.6 and "Adaptive" on Claude Opus 4.8. Size limits are unchanged: each model has a 1M-token context window and 128K tokens of max output.